Will your back end hear from Anthropic when one of your users deletes their Claude account? It won't. The user loses the ability to sign in with Claude after the deletion, and no notice of it reaches your app. The account that the user holds in your product is left for you to handle as you decide. Plan for this behavior when integrating the beta Sign in with Claude service.